**Getting every member of a large group**

*Question:* So I called the Claude API to list a big compliance group and I'm pretty sure I only got part of it. How can I tell, and how do I fetch the rest?

*Answer:* Look at `has_more` in the response from List Compliance Group Members (`GET /v1/compliance/groups/{group_id}/members`). This boolean says whether more records exist beyond the current result set. If it is `true`, take the response's `next_page` token and pass it as the `page` query parameter in your next request:

```bash
curl -G https://api.anthropic.com/v1/compliance/groups/$GROUP_ID/members \
    --data-urlencode "page=$NEXT_PAGE" \
    -H 'anthropic-version: 2026-10-21' \
    -H "Authorization: Bearer $ANTHROPIC_COMPLIANCE_API_KEY"
```

Here `NEXT_PAGE` holds the token. Repeat with each new token until `has_more` is `false`. Treat the token as an opaque string, because its format may change without notice.